Mei works in a repository where `frontend/` and `api/` follow different conventions. When she listed both sets of rules together for Claude Code, she had to label each line with the folder that it governed, and the list became hard to maintain.

Module-specific rules belong in a subdirectory `CLAUDE.md`. A `CLAUDE.md` is a markdown file of instructions for Claude Code, and one placed at `<subdir>/CLAUDE.md` is scoped to that subdirectory. Mei splits her list in two:

```
frontend/CLAUDE.md
api/CLAUDE.md
```

The timing is worth knowing. Claude Code does not load a subdirectory's file at session start. It loads the file on demand, when Claude reads files in that directory. If Mei starts a session at the repository root, the rules in `api/CLAUDE.md` arrive once Claude reads files under `api/`. The project-wide architecture, conventions and commands stay in `<repo-root>/CLAUDE.md`.